A briefing each morning, drafted next steps, then silence until the user is needed: this is the daily pattern Anthropic describes under the heading "Built for judgment". Between briefings, a single message is enough to have a meeting set up or a dashboard built, with the finished result shared back. The agent that works this way is Claude Duet, a research preview running on Opus 5.5.